**Comparing the three skills in the SingleStore plugin for Claude Code**

SingleStore's plugin for Claude Code bundles three skills alongside four slash commands (`/singlestore-explore`, `/singlestore-local`, `/singlestore-query` and `/singlestore-setup`). Each skill's marketplace description says what it is for, and the three address different kinds of request.

| Skill | Main concern |
|---|---|
| `singlestore-cloud-deploy` | Running SingleStore in the cloud |
| `singlestore-integrations` | Connecting other software to SingleStore |
| `singlestore-knowledge` | SingleStore fundamentals and performance |

The first, `singlestore-cloud-deploy`, applies when a user wants to deploy SingleStore to the cloud, go to production, or use SingleStore Helios. Its description also names hosting a managed SingleStore service, creating a Helios cluster, and migrating from a local SingleStore.

Requests about outside software belong to `singlestore-integrations`. That skill is meant for a user who wants to connect an app, driver, ORM, framework or tool to SingleStore, or who asks how a specific connector works.

The description of `singlestore-knowledge` is a list of subjects rather than of situations. Under architecture it names aggregators, leaves and Helios clusters. It goes on to shard and sort keys, rowstore versus columnstore, reference tables, indexes, projections and MySQL compatibility gaps.

Helios appears in two descriptions. Creating a Helios cluster falls under the deployment skill, while Helios clusters as part of SingleStore's architecture fall under the knowledge skill.